To choose a model for a meal-kit company's complaint responder, a developer sends identical Claude API requests to Claude Fable 5 and Claude Sonnet 5.6, changing only the model name. She assumes the two runs are configured alike.

They differ in effort, the parameter that steers how much a model with adaptive thinking thinks. Left unset on the Claude API, effort defaults to `high` on Claude Fable 5 and Claude Fable 5.2, and to `medium` on Claude Opus 5.6, Claude Sonnet 5.6 and Claude Haiku 5.5. Her test therefore compared `high` against `medium`.

Setting the same effort value explicitly on both requests makes the comparison even. Before adding other models to the test, she should check each one's default effort: a model that has no default value does not support the effort parameter.